**Decision guide: choosing a data tool on LSEG's LFA MCP Server**

Commands in the LSEG Financial Analytics Plugin call tools by their exact names, so picking the right data tool comes down to matching the question to a name. Five tools cover estimates, fundamentals, prices and macro data. Four belong to the Quantitative Analytics category (`~~qa`) and one to Time Series (`~~time-series`), two of the plugin's 11 tool categories.

- **If you want what analysts expect**, use `qa_ibes_consensus`. It gives forward-looking IBES consensus estimates for EPS (earnings per share), revenue, EBITDA and DPS (dividends per share), together with the analyst count, dispersion and high/low ranges.
- **If you want what the company reported**, use `qa_company_fundamentals`. Its income statement and balance sheet metrics are historical fiscal year data.
- **If you want a stock's past performance**, use `qa_historical_equity_price`. It returns historical equity prices with OHLCV (open, high, low, close, volume), total returns and beta.
- **If you want price history for any RIC, or intraday detail**, use `tscc_historical_pricing_summaries`. A RIC is an instrument identifier, and this tool accepts any of them. Interday intervals are daily, weekly or monthly, and intraday intervals run from 1 minute to 1 hour.
- **If you want an economic indicator**, use `qa_macroeconomic`. Search its database by mnemonic or by description, then retrieve either the latest values or a time series.

The choice between the two price-history tools depends on the output needed. Total returns and beta point to `qa_historical_equity_price`, while intraday intervals point to `tscc_historical_pricing_summaries`.